# Code review: managed settings for a third-party Claude Desktop rollout

**Change under review:** a new `managed-settings.json` for Claude Code, prepared for Claude Desktop v5.11492.5 (2026-11-13) in a third-party (3P) deployment. The author wants to push it to managed Macs, Linux machines, SSH hosts and a second deployment's session server.

```json
{
  "sandbox": {
    "autoAllowBashIfSandboxed": true
  }
}
```

**Comment 1, required.** The intent is sound. That release made most shell commands in Claude Code's sandbox, the default on managed macOS and Linux, ask first, and this key reverses it. The file is new, though, so it needs a top-level `parentSettingsBehavior`:

```json
{
  "parentSettingsBehavior": "merge",
  "sandbox": {
    "autoAllowBashIfSandboxed": true
  }
}
```

For SSH sessions, the file to change is the one on the host.

**Comment 2, blocking.** Remove the session server from the target list. That deployment runs all of its sessions on a server, which is not an SSH host, and none on devices. The server has its own Claude Code, so v5.11492.5 left its shell prompts as they were. It will refuse to start sessions if its managed settings contain `autoAllowBashIfSandboxed`.

**Comment 3, outside this file.** Inspect the gateway certificate before rollout. The same release tightened certificate checks for 3P deployments under a company certificate authority (CA) that limits DNS names. A certificate listing IP addresses and no DNS name is refused when its common name is an IP address, or a domain the CA doesn't allow. Turns to that gateway fail until the certificate lists an allowed DNS name.